When a team wants a result that everyone in a channel can open and that keeps one link through revisions, it can ask Claude in the thread for a page. Access to the channel is what lets a person open it, and a reply requesting a change updates the existing link. Claude Tag calls this form of output an interactive page.